**Q: Our company has a parent organization with several linked Claude Enterprise orgs. Can one key read the blocked-connector list for each child org?**

Yes, with the right key. On the List Connector Request Blocks endpoint (`GET /v1/organizations/connector_request_blocks`, beta Connectors API), a `read:compliance_org_data` or `read:org_audit` key created for all of a parent organization's linked organizations can pass the `organization_id` query parameter. That reads a child organization instead of the one the key was created in. Give the child's UUID or its `org_`-prefixed ID.

A value in neither format returns 400. You get a 404 if the organization isn't a child of the key's parent or the Connectors API isn't available there. The `read:compliance_org_data` scope also works only while the Compliance API is enabled.